Ending up back where it started is the risk for a team whose agents generate artifacts too large for a human to hold in their head. The remedy is to limit size, so that a person can reason about every piece an agent produces. Both the warning and the remedy come from the Datadog team, which built Temper, a kernel that verifies agent-written specifications, and shared its practices in an Anthropic article dated July 21, 2026.